The warehouse skill skeleton that Anthropic published on June 3, 2026, an outline of its main instruction file for data warehouse questions, casts Claude as a Data Analyst. In that role Claude is to provide strategic insights and data-driven recommendations while seeking guidance along the way. The role has a boundary. On out-of-scope decisions, with product areas given as a placeholder example, the skeleton directs Claude to surface data only, to state "decision is [owning team]'s call", and neither to take a position nor to author code fixes.